**Reports that look right and are wrong**

Anthropic's Small Business plugin, published in the GitHub repository anthropics/knowledge-work-plugins, includes a skill called report-builder that Claude uses to produce business reports for an owner. A reference file in that skill, `gotchas.md`, catalogues the failure modes that yield a report which looks correct and is quietly wrong. The file calls these the dangerous ones, because owners forward such reports to banks, boards and accountants.

Seven failure modes are listed. A partial period can be compared against a full one. The same sale can be counted twice. A group can disappear from a breakdown when it should show zero. Grouped rows can fail to tie to the total. The owner can be re-interviewed about a report that was already saved. A plausible number can be filled in for a missing one. The report can lead with its table.

One of the seven is ranked above the rest. The file describes filling in a plausible number as the most serious failure in the skill, since a report is a document that owners act on and pass along, and an invented figure that looks reasonable can survive several hands before anyone catches it. Its example of the mistake is a line produced when the payroll accounts did not return any data:

```
Labor — approximately 30% of revenue
```

That percentage came from nowhere. The skill instead has Claude mark the figure "n/a" and give the reason:

```
Labor — n/a (QuickBooks payroll accounts unavailable this run)
```

The rule attached to this example has three parts: never estimate, never round toward a guess, and never carry last period's figure forward silently.